**Just added the WordPress plugin to Claude. What do I type first?**

The WordPress plugin's listing in the Claude marketplace offers three ways to start:

- "Help me create a website for my business."
- "Turn my idea into a blog or portfolio website."
- "Help me improve my existing WordPress site."

The first two are for building something new, either a business site or a blog or portfolio. The third is for a site that you already have, where the plugin can refine pages, update menus, connect a domain, check traffic and update the design. Before chatting, authenticate through WordPress.com to set up the connection.